Amazon Bedrock adds a requirement for a company whose customers (end customers) apply to Anthropic for zero data retention (ZDR) on Claude: linked AWS accounts. Once linked, the accounts can't be unlinked by the company itself. ZDR on Amazon Bedrock can extend over the whole account, so the company turns to its account team to learn how to send the traffic of approved end customers.